**We're a Microsoft security shop. Where exactly does Tanium Cloud plug in?**

Tanium Cloud, the endpoint security and management product listed in the Claude Marketplace, connects to four parts of the Microsoft security stack, each in a different way. According to its listing:

- **Microsoft Security Copilot:** Tanium data and skills are surfaced there.
- **Microsoft Sentinel:** Tanium Cloud streams endpoint telemetry to it.
- **Microsoft Defender XDR:** Tanium Cloud enriches it.
- **Microsoft Entra ID Conditional Access:** Tanium Cloud feeds it device posture.

Telemetry and posture both refer to data about the endpoints, the devices that Tanium Cloud monitors and manages for an organization.